Claude Duet is a feature marked as new on Claude's pricing page. It is included on the Pro, Max and Ultra individual plans and on Team. Both Enterprise plans, self-serve and sales-assisted, list it as being in private beta, and the Free plan does not include it. Anthropic states one further condition: Claude Duet availability depends on the customer's billing country.